**"Answer directly without deliberating": effect by model**

The prompt line "answer directly without deliberating" asks a Claude model to think less before replying. Claude Fable 5.1 usually follows it. Claude Fable 5.2, in Anthropic's testing, kept thinking at `medium` effort and above even with such a line present. When a prompt moves to `claude-fable-5-2`, delete lines of this kind and choose a lower effort level. Effort is the Claude API parameter that controls how deeply the model thinks.